**If I tag @Claude in Slack to fix a bug, do I get a code snippet to paste in myself?**

Usually you get something you can review on GitHub. When Claude Tag (Claude working in your team's Slack channels) does code work, the result is typically a draft pull request, and Claude posts the link in the thread where you asked. Claude clones the GitHub repository into its cloud sandbox, edits it there, and pushes the changes back. The pull request is opened under the Claude GitHub App, not under your name, and that holds even when you ask from a one-to-one DM.